**How can my code tell a GitHub-backed plugin marketplace from one people upload into, and is it safe to cache the name?**

Read `source` on the `plugin_marketplace` object from the Claude Enterprise Plugins API. It holds one of four values: `manual`, `github`, `gitlab` or `public_git`. Caching `name` is safe, because a marketplace keeps the same name for its whole lifetime. For ownership, reuse the parser you have for plugins, since `owner` has the same shape on both objects. An excerpt from a marketplace record:

```json
{
  "type": "plugin_marketplace",
  "id": "marketplace_01VbNcMxZaSdFgHjKlQwErTy",
  "name": "engineering-tools",
  "owner": { "type": "organization" },
  "source": "github"
}
```

Fetching the record requires the `read:plugins` scope.